Verification of an Azure Key Vault key for Claude's customer-managed encryption keys (CMEK) fails when the organization tag is missing, so an existing key has to be tagged before use. Start by copying your Anthropic organization ID, either from **Organization settings > Organization and access** in claude.ai or from platform.claude.com/settings/organization. Drop the `org_` prefix, write the UUID in lowercase, and put it in place of the placeholder in `anthropic-org-<ORGANIZATION_UUID>=true`.